The `customer-inquiry-intake` skill, part of the Claude for Manufacturing plugin, tells Claude to detect when an incoming RFQ (request for quote) revises an earlier one and to link the two, without creating a duplicate inquiry. The skill applies the same mechanism to a customer's answers to open questions. Those answers are treated as a revision of the inquiry that already exists, and they never start a new one.